**How do I stop LiteLLM timeouts during long Claude thinking?**

*I run Claude through LiteLLM and streams die when reasoning runs long. What are my options?*

The cause is that LiteLLM's OpenAI-format routes, such as `/chat/completions`, drop the empty events that the Claude API sends to keep a stream open while Claude thinks. Pick one of these remedies:

1. Increase the timeout in your client.
2. Send requests to LiteLLM's `/v1/messages` route.
3. If you run a LiteLLM proxy, open its configuration file and set `sse_keepalive_ping_interval_seconds` to `15` under `litellm_settings`.

A single change is enough. The third option is made in the proxy's configuration, while the first two change how the client waits or which route it calls. The problem can occur even in apps that never display thinking summaries.